Mei, an event planner at a small agency on the Claude Team plan, has just made her venue-comparison workflow available company-wide, yet a colleague says it isn't listed. Mei published it as a skill, a packaged workflow for Claude, by clicking "Publish to org."

Her agency doesn't require review. On Team and Enterprise plans, a skill published without required review goes to the organization's library and is available for everyone in the organization to install.

Security scanning can explain the gap. If the organization has security scanning turned on, the skill isn't listed for others until it passes the scan, which usually takes a few minutes. Mei's colleague can look again after that short wait.